**Round two of compaction on `claude-fable-5-2`: what goes into the new block, and what stays outside it?**

The new compaction block covers the old summary plus every message that follows it in the second compaction request. Whatever you leave out of that request stays outside and becomes the new block's kept turns, the turns sent after it. Thinking that Claude produced once the first block was in place is bound to that block, and it stays valid through later compactions that meet the preserved-thinking conditions: a model with preserved thinking runs the compaction, kept turns follow directly and unchanged, and `system` and `tools` stay the same. For thinking to last through two compactions, both must have run on such a model. This Claude API feature is in beta (`compact-2026-09-04`).